**Tasks that can still run locally after moving to the cloud**

A member whose conversation tasks now run in the cloud may still have Cowork work running on their own computer. This can happen with a newly created scheduled task or with a new task added to a local project that already exists, provided Cowork is on for that member. Administrators who manage computers under the HIPAA configuration should expect this mix. The setting that sends conversation-started tasks to the cloud is unified Claude being on for the member.